**Code review: enabling dynamic workflows in TypeScript**

The change below turns on dynamic workflows for a Claude Managed Agents (beta) agent, which lets it write a workflow and start a run of many agents.

```typescript
const agent = await client.beta.agents.create({
  name: "Contract Reviewer",
  model: "claude-opus-5-6",
  system: "You review contracts. Always use a workflow run.",
  multiagent: { type: "multiagent_20261001", workflows: { type: "enabled" } } as any,
});
```

**Comment 1: remove `as any`.** The cast is there because our SDK release predates the dynamic workflow types. Forcing an older SDK to accept the block by casting it, casting the `workflow_run.*` events or suppressing the type checker is the wrong fix. Upgrade the SDK. If we can't, build this request with cURL or `ant` and leave a note to upgrade.

**Comment 2: replace "Always use a workflow run."** The prompt does need a line about runs, because enabling workflows supplies only the ability to start them. This line is the wrong one, though. Every agent in a run spends tokens, so the prompt should identify the tasks that justify a run and the small ones the agent handles alone. For a code agent the large task might be scanning a whole repository; here it is a stack of contracts.

**Comment 3: say what happens on failure.** Add an instruction so that one failed agent doesn't end the job and the skipped contract is reported.

Suggested version, after the upgrade:

```typescript
const agent = await client.beta.agents.create({
  name: "Contract Reviewer",
  model: "claude-opus-5-6",
  system: "You review contracts. When you're asked to review more than a few contracts, start a workflow run that reads them in parallel and combines the findings. Review one or two contracts yourself, without a run. One agent failing must not fail the run. List a contract whose agent failed as not covered.",
  multiagent: { type: "multiagent_20261001", workflows: { type: "enabled" } },
});
```